Mid-negotiation, a practice tool for salary talks restarts from a summary, and the exact wording of the last offer is gone. The developer wants the latest exchange carried over verbatim.

A message thread (append-only; beta header `message-threads-2026-08-12`) restarted after threshold compaction (beta header `compact-2026-01-12`) can include recent turns. In the create request, place them after the `assistant` message holding the `compaction` block, and finish on a `user` message:

```json
"messages": [
  { "role": "assistant", "content": [{ "type": "compaction", "content": "[summary text]" }] },
  { "role": "user", "content": "What's your best offer?" },
  { "role": "assistant", "content": [{ "type": "text", "text": "[last offer]" }] },
  { "role": "user", "content": "I'd like to counter." }
]
```

On models with preserved thinking, strip `thinking` and `redacted_thinking` blocks from the added turns. Nothing may precede the block's message, and the `compact_20260112` edit with `pause_after_compaction` set to `true` stays. Supported platforms are the Claude API, Claude Platform on AWS, and Claude in Microsoft Foundry.